Re-applying a saved configuration can run into a permission limit on Claude Platform. If an automated workload using a Workload Identity Federation (WIF) token sends `organization_role` with the value `admin`, the operation is not allowed, even when the service account holds that role already and nothing would change. Creating a new account as admin is equally unavailable to it. That step belongs in the Claude Console or with an interactive token, meaning one from a user's login that acts as that user.